When Claude calls Notion's HTTP API through Claude Tag, the Notion integration secret is added outside the sandbox, at the network boundary. The piece responsible for that injection is called the Agent Proxy. The secret it injects is Claude's own credential for Notion, saved by an admin when the Notion connector was added on the Claude's connectors tab.